Getting an unplaced Claude for Government tenant administrator into an organization can be done in two ways. One is to ask Anthropic. The other risks side effects, since for as long as it is in place, anyone on the same email domain who signs in is caught too: newcomers receive accounts in the target organization, and members of other organizations whose accounts aren't directory-managed move into it, with both results remaining after cleanup. That second method is a sign-in rule for the administrator's email domain, added just before they sign out and back in and removed once they have done so.